**The clocks in a Claude file upload**

An upload from Claude to a remote MCP server involves several time limits. They belong to the experimental extension `io.modelcontextprotocol/files`, which Claude uses with connectors added from the Connectors Directory and which is expected to have breaking changes. In the flow, the server answers a first tool call with upload targets (URLs for the bytes) and a `requestState` string, and Claude later calls the tool a second time with that string.

| Clock | One target | Several targets |
| --- | --- | --- |
| Target URL stays valid, counted from when it is returned | at least 20 minutes | at least 75 minutes |
| `requestState` expires | after about an hour | after about two hours |
| Response to the second call | well within 60 seconds | well within 60 seconds |

The URL needs its long window because a large file can reach storage that late. The window also has a ceiling, since each target must stop working before `requestState` expires.

Timing matters at the target too. It should send its `2xx` status only once the whole file is stored, and send the response uncompressed. Claude ignores the body, and any other status fails the upload.

The expiry of `requestState` governs cleanup. After a failed upload the server gets no second call, so it deletes the staged bytes once `requestState` has expired. After a successful upload, the server finalizes the checked file by copying it out of staging, runs the tool, and still keeps the staged bytes until that expiry. If finalizing fails, the tool doesn't run and the result has `isError: true`.

If the second call's response takes 60 seconds without reaching Claude, Claude can tell the user that it doesn't know whether the tool ran.